**A first pass over prior authorization request packets**

When a reviewer wants Claude to digest the documents in a prior authorization request packet and run a set of initial checks, with a human verifying those checks afterward, the tool built for that job is the Prior Auth Review sample skill. It also goes by the name Prior Authorization skill. Human verification is part of its design: the skill handles the initial checking, and a reviewer is expected to confirm what it found.